# Configuration review: a Claude Desktop settings export on a Linux device

An administrator edited `/etc/claude-desktop/managed-settings.json` so that Claude Desktop would use the remote server and Claude Code preinstalled on the team's SSH hosts. The hosts have a corporate launcher in `processWrapper`, and the team wants to hold updates. The file came from the in-app configuration window as a JSON export, which its `$schemaVersion` key reveals. These lines were added at the top level, with the existing content omitted here:

```json
{
  "sshHostProgramsPreinstalled": true,
  "disableAutoUpdates": true
}
```

**Blocking: wrong placement.** One top-level key in an export makes Claude Desktop ignore all nested settings, including the connection. Each key has a nested place, and it goes inside the existing object when the file already has one:

```json
{
  "codeSurface": { "sshHostProgramsPreinstalled": true },
  "autoUpdate": { "disabled": true },
  "workspace": { "claudeCodeProcessWrapperEnabled": true }
}
```

**Blocking: launcher key missing.** Hosts with a launcher need both programs preinstalled like any other host. They also need `claudeCodeProcessWrapperEnabled` set to `true` in the same policy, which the corrected version adds, and in the bootstrap response or Enterprise Admin Console if the team uses one. Without it, new sessions can start without the launcher.

**Follow-up: the hold is incomplete.** `autoUpdate.disabled` is the export's form of `disableAutoUpdates`. From now on Claude Desktop fetches no updates, not even security fixes, until the team distributes releases itself. Other app-behavior keys, such as a proxy key, belong in this same policy, and `disableAutoUpdates` must also be set in any bootstrap server or Enterprise Admin Console in use.

Because these are Linux devices, hold updates from apt as well. Each user should restart Claude Desktop once after the hold arrives, since an update that was already downloaded can still install. Prepare the hosts for whichever version runs after that restart.